"My claim is ______. One reason is ______." gives a below-level writer a structure while the ideas remain the student's to supply, and "The author argues that ______ because ______" works the same way. By contrast, "The author argues that slavery was wrong because…" already answers the task and is listed as a failure mode. The distinction between thinking-structuring supports and answer-giving starters is part of rule R4 in the ELA (English language arts) reference of Anthropic's `k12-lesson-differentiation` skill.